**About to add a redirect URI to our live Claude OAuth app so that connector sign-up works. Safe to just save it?**

Check the consequences first. On a live app, adding a redirect URI can start a review, and that review can limit sign-in to test users. You may not need the change at all: for sign-up with Claude from a connector (beta), the app needs a redirect URI pointing to your authorization server, and if a registered URI already points there, nothing has to be added. Otherwise, open the app in the Claude Console, go to the **Settings** tab, add the URI for your authorization server, and click **Save changes**.